# Questions and answers: Cowork tasks, folders and plugins after a move in Claude Desktop

**Does a person have to reconnect Cowork folders after the automatic copy?**
No. Claude Desktop v5.1231.0 (2026-11-10) changed the managed key `claudeAiImport` so that, with `automatic3pImport`, the copy kept each Cowork project's description and folders and each Cowork session's folders. The app reconnects them and does not ask first. Cowork can then read and change those files as it could before the move.

**How long may a scheduled Cowork task delete files in one of its folders?**
The approval lasts 30 days when `mcpScheduledTaskApprovalLifetimeDays` is unset. Version 5.1231.0 made this key also set the number of days for the delete approval, and a value of `0` turns that approval off. With the key unset, the task's other approvals remain without a limit.

**Do scheduled tasks from another device's export start running at once?**
They do not. Version 4.23118.0 (2026-11-05) let Import, with `claudeAiImport` `enabled`, bring over attached files, projects and their files, memory, scheduled tasks, saved skills, uploaded plugins, some app preferences and local MCP servers. It does so once the user confirms that the export belongs to them. The tasks arrive turned off, and the plugins and skills do too.

**Why did some organization plugins vanish on a device that imported nothing?**
They may have been installed by `organizationPluginsUrl`. Version 4.23118.0 removed this key in a breaking change, and its plugins fail to load even if the key is still present. Administrators should use `allowedPluginMarketplaces` in its place.